Two tool names, `run_query` and `list_database_targets`, make up the tool list of a Claude marketplace plugin built to secure AI agent access with identity-first controls. Palo Alto Networks is the company behind it. The marketplace titles the plugin "Secure AI Agents", and its full name is Idira Secure AI Agents.